**Q: Where should my Claude Code mod keep user settings so they're there tomorrow? And is that storage permanent?**

Put them in `$.store`, the mod's key-value store, which is meant for settings, history, and whatever the user expects to see again next time.

It isn't strictly permanent. A value stays until your mod deletes it, or until no session has read or written the store for `cleanupPeriodDays`. Anthropic-hosted cloud sessions are an exception where values can go missing earlier: the store is saved on the session's VM, so a new cloud session, or a session reopened after its VM was reclaimed, lacks previously saved values. Give reads a default, as in `(await $.store.get('count')) ?? 0`.